**Permissions in Notion's External Agents**

External Agents is a feature of Notion, the collaborative AI workspace, that lets customers create Claude agents inside the product. Notion built it on Claude Managed Agents, Anthropic's suite of composable APIs for building and deploying agents at scale. When Anthropic asked how Notion makes sure that teams of such agents act safely, product manager Eric Liu described the permission model.

The starting state is closed. Liu said that every agent a user creates is locked down by default from a permission standpoint, meaning it begins as private. The agent has to be shared explicitly.

Access is also graded. Notion offers several different permissions for an agent, and Liu named three of them: some people are only able to chat with it, some can trigger it, and some can edit it.

Liu tied this design to the situation of a team working together. With 20 or 30 people on the same shared task board, the difficulty is making sure that the right person is brought in at the right point. For Notion, he said, solving the automated workflow also means solving the permissions and collaboration problems: "Those go hand in hand."

The concern with bringing people in at the right moment matches how Liu described the broader direction of the work. The question, as he framed it, is how humans can become the reviewers of agentic work rather than directly the doers. He added that he thinks this paradigm applies to a lot of AI.